Claude Duet for Mac takes files in three ways: attaching a file, dropping it in, or opening it with the app. It also has a "Take Window Screenshot" option, reached by clicking "+", which attaches a picture of another app's window. Upload and viewing happen at different moments. The picture uploads when the window is picked, and Claude sees it when the user sends it.